A graduate student cleaning up analysis scripts wants Claude Code to retry a task again and again, but he also wants to cap the number of rounds and to name a phrase that marks the work as finished. The `/ralph-loop` command of the Ralph Loop plugin accepts both. Its argument hint reads:

```
PROMPT [--max-iterations N] [--completion-promise TEXT]
```

`PROMPT` is the task description that is fed back to Claude on each iteration. The two bracketed options are optional: `--max-iterations N` sets a maximum number of iterations, and `--completion-promise TEXT` sets the completion promise, a text that Claude may output only when it is completely true. Using both, the student could type:

```bash
/ralph-loop "Clean up the analysis scripts" --max-iterations 10 --completion-promise "DONE"
```

He could also leave out either option, or give the prompt alone.